**Keyless Foundry sign-in and users who are already connected**

Keyless Foundry sign-in in Claude for Microsoft 365 does not take over connections that already exist. A user who connected to the Microsoft Foundry resource with the API key before the admin made the switch keeps that connection. The Claude Office add-in goes on sending the stored key for that user, and it does so until the user logs out.